The `display` field on the `ThinkingConfig` types controls thinking display in the Claude Agent SDK for Python. Version 0.1.65 added it, with the SDK forwarding the value to the CLI as `--thinking-display`. It let callers override the default `"omitted"` behavior of Opus 4.7 and receive summarized thinking text.